When a team in a HIPAA-enabled Claude API organization names a workspace or files a support ticket, it is filling in a field that is not expected to contain protected health information (PHI). The same expectation applies to billing data and to user information, meaning a user's name, email, and phone number. These four categories are treated that way under Anthropic's Business Associate Agreement (BAA), the signed agreement that HIPAA readiness depends on.